**Sending a query result back to code that asked for it**

Your application has run a SQL query because Claude Opus 5.6's code requested it inside the code execution container. The rows don't go back alone. The client builds a new Messages request that repeats the user's first message, then the whole assistant turn from the pause, and ends with a user message holding the `tool_result`. That assistant turn includes the `text` block, the `server_tool_use` block with the code, and the `tool_use` block with its `caller` field. This full-history request is how programmatic tool calling continues on the Claude API, a feature that needs `code_execution_20260120` or a later tool version.